**Q: I worked out that cache reads on Claude Sonnet 5 cost 10% of input. Can I reuse that ratio for the other models in my spreadsheet?**

No. Prompt caching reads are priced differently by model. Claude Sonnet 5 charges $0.20 per million tokens against a $2 base input price, which is 10%, but the ratio is 5% on Claude Sonnet 5.6 and 2.5% on Claude Fable 5.2. Pull each figure from the Claude Platform Pricing page at https://platform.claude.com/docs/en/about-claude/pricing. That page carries the full price list for Claude models, and prompt caching rates are included in it, as are batch discounts (Batch API requests are 50% off). Fill in your spreadsheet row by row from there.